`ExitWorktree` is the Claude Code tool that exits a git worktree session. It keeps or removes the worktree and returns to the original directory. In Manual mode on Claude Code v2.1.327 or later, it asks before removing a worktree that has unpushed commits or files that `git status` lists. Subagents that already run in their own working directory, such as those with `isolation: worktree`, don't have access to it.